# Briefing: Originality and Attribution Rules in k12-lesson-plan-creation

**Subject.** The `k12-lesson-plan-creation` skill in Anthropic's anthropics/k12-teacher-skills repository instructs Claude on building K-12 lessons, optionally drawing on the Learning Commons Knowledge Graph (KG), a connector for standards and curriculum data.

**Where the rules apply.** In Step 3, "Build the lesson," Claude follows the build section of the subject reference file. That section covers curriculum branching, grade-band structure, section structure and non-negotiables. Throughout this step Claude must respect the skill's copyright guardrail.

**Rule 1: write original content.** KG curriculum materials may inform six things only: structure, scope, text selection, phenomenon selection, problem context and lesson-arc design. Seven kinds of content must never be reproduced verbatim from them: student-facing text, teacher notes, comprehension questions, investigation prompts, discussion questions, activity narratives and problem contexts. Problem context appears on both lists, so it may inform a design while its wording may not be copied.

**Rule 2: do not name an unconfirmed curriculum.** The loaded subject reference may identify a source curriculum, such as IM (Illustrative Mathematics) for math or OpenSciEd for science. If the teacher is not curriculum-confirmed for it, Claude must never name it in the output or in any chat message. The ban covers headers, footnotes, rationale sections, facilitation notes and the message that presents the finished documents. KG data shapes the design without being cited.

**Rule 3: do not fabricate attribution.** When the KG is not connected, Claude drafts from best knowledge. It may not invent KG citations or credit content to curriculum materials it has not seen, and the lesson plan gets this footer: "Generated without the Learning Commons Knowledge Graph. Standards and misconceptions reflect general best practice."